**Policy rules that need a judgment call**

Some clauses cannot be settled by an objective fact. "No one who looks under 25" depends on how a depicted person appears. The Claude Cookbook's content moderation guide, "Content policy enforcement with Claude", represents a clause like this as a field whose value the model judges, and names the technique an LLM assertion. For teams whose policy grows one line at a time, the same guide demonstrates how a single sentence of plain English becomes a new rule.